**Where to type the commands when Claude Code lives in WSL**

If you want Claude Code inside a Linux distribution on a Windows computer, do not install or start it from PowerShell or CMD. Open the distribution's own terminal instead, and enter the Linux install command, `curl -fsSL https://claude.ai/install.sh | bash`. Start sessions from that terminal as well by running `claude`. This is the WSL route for Claude Code, as opposed to the native Windows install.